**Q: Does the Usage and Cost Analytics API leave out requests that a linked customer paid for? I figured an organization's API would only report its own spend.**

It includes them. For an app that uses Linked billing, part of Claude Platform OAuth (a Beta Service), the Usage and Cost Analytics API reports usage for each user profile, the record you create in your organization to link a customer. Its counts cover the requests billed to your organization and the requests billed to the customer.

The Claude Console counts the same way: on the User profiles page, a customer-paid request still adds to **Requests** and **Tokens**. A back end that needs each customer's usage can read it from this API, calling with an Admin API credential.